**Q: Who's allowed to switch our identity provider? We have a Claude Enterprise plan and also use Claude Console.**

The required role depends on the product. On a Claude Team or Enterprise plan, the person switching the identity provider (IdP), the service behind your single sign-on, must be an Owner or Primary Owner. On Claude Console, that person must be an Admin.

Confirm the role before you begin, since the migration includes changing the provisioning mode on all connected Claude or Console organizations if you use SCIM provisioning. One exception applies: when your parent organization is enrolled in Centralized Management, parent Owners and Admins manage identity providers at admin.claude.com instead.